Game masters run tabletop campaigns from a desktop map tool, which opens the studio's own web login page, where Claude is one of the options. The tool's developer assumes that the page handles all the security and the tool only collects a code.

The tool has duties of its own. With Sign in with Claude, a beta service, a login page opened by a waiting app acts as that app's OAuth server. The app sends its own `state` and code challenge to the page. When the redirect comes back, the app checks `state`, then redeems the single-use code with its verifier.

Going through the studio's page doesn't lift the rules that cover a sign-in run by the app itself. Nobody may paste the callback's URL or its code into the tool, and no sign-in may start where the callback can't reach the device that started it.